**I'd rather not manage GitHub credentials on the runner hosts. Does the Claude Code self-hosted runner offer another way to clone?**

For repositories on github.com, yes. `--use-anthropic-git-proxy` clones through the Anthropic git proxy instead of customer-managed git auth. It is off by default, and the environment form is `CLAUDE_RUNNER_USE_GIT_PROXY=1`.

```bash
claude self-hosted-runner --capacity 1 --use-anthropic-git-proxy
```

The runner refuses to start unless it has `--capacity 1` and git 2.32 or later, and the flag also requires Claude Code v2.1.267 or later. It supersedes the URL rewrite flags, `--git-host-rewrite` and `--git-ssh-rewrite`. The runner is the process that executes cloud sessions on your own machines, and self-hosted environments are in public beta on Team and Enterprise plans.